**Q: We route Claude Desktop through a gateway with our own model alias, and there's no cost estimate for it. How is cost worked out?**

In a third-party (Desktop 3P) deployment with usage analytics on, Claude Desktop calculates the estimate on the device, in US dollars, for each conversation and model. It uses either Anthropic list prices or the rates that you set under **Models** on the **Connection** page, and it labels the estimate `list` or `managed` to show which it used. A report might carry `0.0133` with the label `list`.

Your alias is the likely cause. A model ID that the app can't match to a Claude model, such as a gateway alias, has no estimate unless you set a rate for that exact ID.